The rule of thumb that a million tokens is about 750k words describes only Claude models from before Claude Opus 4.7. Using it for a newer model overestimates how much text fits. The better approximation there is 555k words, or 2.5M Unicode characters, per 1M tokens. The lower figure comes from the current tokenizer, the one introduced with Claude Opus 4.7.